`match.condition` is a String in a federation rule's match conditions, exposed by the `anthropic_federation_rules` data source of the Anthropic Terraform provider. It contains a CEL (Common Expression Language) expression over the token's claims, intended for logic that the structural fields can't express. The expression must evaluate to a boolean and may reference only the `claims` variable. A constant-true expression, such as `true`, is rejected with 400.